An engineer writing firmware-update tooling for warehouse scanners calls Claude from a small program with a plain HTTP client and no SDK. He wants to switch on an experimental feature and needs to know what the request should contain.

On the Claude API, experimental features are called betas, and a raw request enables one through the `anthropic-beta` header. A call to the messages endpoint carries it beside three other headers:

```http
POST /v1/messages
Authorization: Bearer YOUR_API_KEY
anthropic-version: 2026-10-21
anthropic-beta: BETA_FEATURE_NAME
content-type: application/json
```

He puts his API key after `Bearer` in `Authorization`, sets `anthropic-version` to `2026-10-21`, and declares a JSON body with `content-type`. `BETA_FEATURE_NAME` is a placeholder, which he replaces with the exact name that the feature's documentation gives.